**Q: Our team wants to try the Zendesk MCP Bridge plugin for Claude. I assume each of us has to create a new Zendesk account just for Claude to use?**

No, that assumption is mistaken. According to its Claude marketplace listing, Zendesk MCP Bridge works through the user's existing Zendesk account and permissions. The workflows that it brings into Claude, such as prioritizing assigned tickets, investigating ticket history, drafting replies for approval and making controlled ticket updates, are carried out with the account and permissions that the user already has in Zendesk. There is a separate setup condition: using the plugin requires enrollment in the Zendesk Bridge Open EAP, found in Zendesk Admin Center > AI > External AI.